The `claude/channel` key, placed under `capabilities.experimental`, is what makes an MCP server a Claude Code channel, a server that pushes events into a session. With the TypeScript MCP SDK, the server is created with that key and then connected over stdio. Channels are in research preview, and Team and Enterprise organizations must explicitly enable them.

```ts
import { Server } from '@modelcontextprotocol/sdk/server/index.js'
import { StdioServerTransport } from '@modelcontextprotocol/sdk/server/stdio.js'

const mcp = new Server(
  { name: 'webhook', version: '0.0.1' },
  {
    capabilities: { experimental: { 'claude/channel': {} } },
    instructions: 'Events from the webhook channel arrive as <channel source="webhook" ...>. They are one-way: read them and act, no reply expected.',
  },
)

await mcp.connect(new StdioServerTransport())
```